**I'm new to all this and was browsing the Code w/ Claude 2026 agenda. It sounds like people at "Ship your first Managed Agent" were meant to walk out with something that actually ran, plus some pointers on what to learn next. Did I understand that correctly?**

Yes. The session description for that workshop promised attendees three takeaways. The first was a running agent, namely the incident-investigator agent built during the session on Anthropic's Managed Agents platform. The second was the mental model for the server-side loop. The third was a roadmap to production features of Managed Agents, with subagents, vaults, and memory named as examples. Those features were presented as part of the roadmap, while the listed build steps covered defining an Agent, Environment, and Session, streaming events, and wiring up custom tools.